**Q: Should my MCP App resource be addressed with an `http://localhost` URL, since that's where my server runs?**

No. The resource that holds an MCP App's HTML uses the `ui://` URI scheme, and a host fetches it by that URI through `resources/read`. The JavaScript MCP Apps quickstart (`@modelcontextprotocol/ext-apps` 1.x) defines the URI once:

```js
const DICE_UI = 'ui://quickstart/dice';
```

That constant then appears in three places:

- In the config of the `roll_dice` tool, as `_meta: { ui: { resourceUri: DICE_UI } }`.
- As the third argument of `registerAppResource(server, 'Dice view', DICE_UI, ...)`.
- In the content entry that the resource callback returns, as `uri: DICE_UI`.

When a host that supports MCP Apps calls the tool, it reads `_meta.ui.resourceUri`, fetches the resource with that URI, and renders the HTML in a sandboxed frame.